`CLAUDE_CODE_DISABLE_NONESSENTIAL_TRAFFIC=1` is one part of the Claude Code plugin setup for fleets that have no outbound git access, and it also switches off plugin auto-update. The other parts are a plugin seed, which is a plugins directory populated at build time, and `directory` or `file` marketplace sources placed on a shared mount.

```bash
export CLAUDE_CODE_PLUGIN_SEED_DIR=/opt/claude-seed
export CLAUDE_CODE_DISABLE_NONESSENTIAL_TRAFFIC=1
```